To see which members, products, or models account for an organization's usage and estimated spend in Claude for Government, administrators gained a view spanning as many as 31 days at a time. Release 2026.12.16.1 placed it on the organization's Analytics page as a beta tab named **Breakdown**.